Routing a Claude API conversation to another model does not give the harness a chance to rebuild its system prompt or tools. If the rebuilt text carries on into later requests on the model that produced the `thinking` blocks, the preserved-thinking prefix check fails. Even a fixed prompt per model can fail: observed on 2026-12-16 in `"error"` mode, going from Claude Sonnet 5.5 to Claude Opus 5.5 that way returned a 400. Re-rendering is safe only at a user-invoked reset, a new conversation, or a post-compaction request with no thinking blocks, which are the declared boundaries.